**Which request to send: adding a telemetry destination workspace on three platforms**

The beta endpoint Add a Telemetry Destination Workspace adds a single workspace to the workspace list of a telemetry destination, a target for workspaces' spans. Its path is `POST /v1/organizations/telemetry_destinations/{destination_id}/workspaces/{workspace_id}` everywhere. The base URL and the authentication depend on the platform.

If you call the Claude API directly, use `api.anthropic.com` with a bearer API key and an empty body:

```bash
curl https://api.anthropic.com/v1/organizations/telemetry_destinations/$DESTINATION_ID/workspaces/$WORKSPACE_ID \
    -X POST \
    -H 'Content-Length: 0' \
    -H 'anthropic-version: 2026-10-21' \
    -H "Authorization: Bearer $ANTHROPIC_API_KEY"
```

If your organization is on Claude Platform on AWS, address the regional host and sign the request with SigV4 using AWS credentials. This form also sends a session token and an `anthropic-workspace-id` header:

```bash
curl https://aws-external-anthropic.$AWS_REGION.api.aws/v1/organizations/telemetry_destinations/$DESTINATION_ID/workspaces/$WORKSPACE_ID \
    -X POST \
    -H 'anthropic-version: 2026-10-21' \
    --aws-sigv4 "aws:amz:$AWS_REGION:aws-external-anthropic" \
    --user "$AWS_ACCESS_KEY_ID:$AWS_SECRET_ACCESS_KEY" \
    -H "x-amz-security-token: $AWS_SESSION_TOKEN" \
    -H "anthropic-workspace-id: $ANTHROPIC_AWS_WORKSPACE_ID"
```

For Google Cloud (Anthropic managed), the path sits behind a project prefix on `claude.googleapis.com`, and the bearer token comes from gcloud:

```bash
curl https://claude.googleapis.com/v1/projects/$ANTHROPIC_GOOGLE_CLOUD_PROJECT/locations/global/claudeOrganization/invoke/v1/organizations/telemetry_destinations/$DESTINATION_ID/workspaces/$WORKSPACE_ID \
    -X POST \
    -H 'Content-Length: 0' \
    -H 'anthropic-version: 2026-10-21' \
    -H "Authorization: Bearer $(gcloud auth application-default print-access-token)"
```

All three requests name the destination and the workspace in the URL, and all three set `anthropic-version` to `2026-10-21`. The direct and Google Cloud forms authenticate with an `Authorization: Bearer` header, whereas the AWS form relies on curl's `--aws-sigv4` and `--user` options.